The Descript plugin for Claude, a video and podcast editor in the Claude marketplace, can make social clips. According to its listing, it finds the strongest moments in a long recording and cuts them into vertical clips. Those clips come with captions and speaker cropping. The feature appears among the plugin's key features under the name "Make social clips."